No custom integration code has to be written to connect Claude to an nCino environment, according to the Claude marketplace listing that offers the connection. The link rests on the Model Context Protocol, which is an open protocol. The connector built on that foundation is the nCino MCP, meant for administrators who want to troubleshoot and manage nCino configuration with Claude.